**Q: I believed Claude reasons once up front and then just fires off tool calls. Can an agent rethink after each result?**

It can. Adaptive thinking (`"type": "adaptive"`) combines with one tool call or several in the Messages API. An agent can reason between calls and keep that reasoning from one turn to the next.

Your loop has to pass the thinking blocks back correctly. They're required when you return tool results, and they must be unchanged, even when empty. With the Python SDK, append the entire content:

```python
response = client.messages.create(
    model="claude-opus-5-6",
    max_tokens=16000,
    thinking={"type": "adaptive"},
    messages=messages,
)
messages.append({"role": "assistant", "content": response.content})
```

The snippet omits tool definitions, and `client` is `anthropic.Anthropic()`. One conflict to watch: a forced tool call or a prefill skips thinking or returns an error.